The connect token that a cluster or host uses on a Claude Enterprise MCP tunnel becomes a liability once it leaks. A person with a copy could take requests meant for the organization's MCP servers. Cutting off that access takes three moves: an Owner (Owner or Primary Owner) revokes the token, the tunnel's certificates and tokens are checked for changes, and new connect tokens are deployed to the clusters and hosts that relied on the leaked one.